A job that mines 80 session transcripts can be expected to cost considerably more than one that mines 10 of comparable length, since the spend scales roughly in proportion to the count and length of the input sessions. The tokens consumed are charged at ordinary API rates for whichever model was picked, such as Claude Opus 5.6 or Claude Haiku 5.5. These are the billing terms for dreams, the memory-curation feature of Claude Managed Agents that is in research preview.